An owner with only Desktop is walked through folder setup and gets the recommended structure created. A calendar brings `business-pulse`, and a mail connector brings the top 3 unread invoice-related emails. Storefront or point-of-sale connectors with orders and stock lead to `inventory-planner`. A CRM leads to `lead-triage`, ranking open leads and recommending today's callbacks with nothing written back. Accounting ledgers and payments or point-of-sale connectors, including payments-only ones lacking stock data, lead to `cash-flow-snapshot`. These six rungs, given here from sixth to first, are the category-keyed recipe selection in the `smb-onboard` checklist of Anthropic's Small Business plugin.